A pull request for a screenwriting assistant adds one extra header to its message calls, so the app can opt into something still in beta. The release is on hold because the reviewer wants a matching permissions change and has spent an hour hunting for a beta-flavored action name to add.

No such action is needed on Claude Platform on AWS. Each IAM action also authorizes requests that use the `anthropic-beta` header, so beta variants of a route do not require a separate action. The assistant's role already allows `aws-external-anthropic:CreateInference`, which authorizes `POST /v1/messages`, and that grant covers the call with or without the header.

The rule holds for the other routes too. If the app uploads drafts through `POST /v1/files` with `anthropic-beta` set, `CreateFile` is still the action to allow. The reviewer can approve the change with the policy untouched.